"How much room do we really have?" asks the operations lead at a pharmacy-refill reminder service, which splits its Claude traffic across a production workspace and an experiments workspace. So far the answer has been a spreadsheet that someone updates from memory, and nobody trusts it.

Claude Platform's Rate Limits API lets code read those figures. It has report endpoints for the rate limits of the organization and for the rate limits of its workspaces, and those endpoints support filters. A scheduled job can call them and fill the spreadsheet from the platform's answer. The endpoints and their filters are described at `https://platform.claude.com/docs/en/manage-claude/rate-limits-api.md`. Because docs URLs ending in `.md` return Markdown, the page can be read from a terminal:

```bash
curl https://platform.claude.com/docs/en/manage-claude/rate-limits-api.md
```